**Getting a prompt before Claude leaves the sandbox**

A retry outside the Claude Code sandbox does not always come with a prompt, because the session's permission mode and permission rules determine whether one appears. Someone working in auto mode or `bypassPermissions` mode who wants to be asked about these Bash retries needs an ask rule. The rule matches the parameter that Claude uses for the retry and is written `Bash(dangerouslyDisableSandbox:true)`.